A chief operating officer at a mid-sized pharmaceutical company worries that writing rules for AI will slow her scientists down, and she is tempted to postpone it until after the pilots. Anthropic's Enterprise AI Transformation Guide for Life Sciences argues the opposite: the earlier an organization prioritizes governance, the more durable its AI program will be. The guide says a good AI governance framework enables innovation while managing risk, through policies that balance protection with productivity. It names four key components. Access controls determine who can use AI systems and what data they reach. Usage guidelines clarify acceptable applications and prohibit problematic ones. Quality standards set review requirements and accuracy thresholds. Compliance protocols meet regulatory requirements across jurisdictions. Governance, in the guide's sequence, puts the compliance frameworks into practice, so she can ask her steering committee to draft policies under those four headings now.